The developer of a podcast editing app has written release instructions and a check script for her coding agent. She currently pastes both into the system prompt, worried that the agent won't otherwise know they exist.

Repository skills in Claude Managed Agents (beta) remove the need for pasting. A skill is a directory holding a `SKILL.md` file plus supporting files. When a session in a cloud sandbox mounts a GitHub repository, the agent receives three things for each skill discovered in the root `.claude/skills` directory: its name, its description and its path in the sandbox.

Once a task matches a skill, the agent reads that skill's `SKILL.md`, including any scripts and resources the skill ships. She can put the instructions in `.claude/skills/release-process/SKILL.md` and the script in `.claude/skills/release-process/scripts/run_checks.sh`, and the agent uses them automatically when they are relevant.